A repository with no git remote can still reach a Claude Code cloud session, and so can a github.com repository that lacks the Claude GitHub App. In cases like these Claude Code packages the local repository as a bundle and uploads it, and having connected GitHub through `/web-setup` doesn't prevent the upload for a repository without the App. Bundling happens when you run `claude --cloud` with feature-flag fetching on. It is refused where the HIPAA configuration is applied.